# Troubleshooting Claude Tag: someone unexpected invoked Claude in a Slack channel

**Symptom.** Claude Tag, which runs Claude in your connected Slack workspace, answered a person you didn't expect to have access. Three explanations are worth checking.

**The person has no Claude account.** This is the default behavior. Until an Owner narrows access, everyone in a connected Slack workspace can invoke Claude in channels, and holding a Claude account isn't required.

**The person belongs to another workspace on your Slack Enterprise Grid.** Look at whether the channel is shared with your workspace. On a Grid where no other Claude organization is paired, people from unpaired workspaces can invoke Claude in such a channel too. An Owner's restriction on who can use Claude covers these people as well.

**You expected network controls to block the message.** A Claude organization on the Enterprise plan can have an IP allowlist and tenant restrictions. Neither control covers the messages that people send Claude in Slack, so neither determines who can invoke Claude there.

**Fix.** Ask an Owner to restrict member access. The path starts under **Claude's access**: the **Channels** tab has a **Slack** row, that row opens the **Slack** page, and the control sits on its **Advanced** tab. Team plans offer **Restrict to your organization**, which requires a Claude account in your organization and applies outside Slack Connect channels. Enterprise plans offer **Restrict to roles with Claude Tag access**, which requires a role granting the **Claude Tag in Slack** capability.